# How to list the telemetry destinations that cover a workspace with Terraform

These steps use `anthropic_telemetry_destinations`, a data source in the public beta Anthropic Terraform provider (`anthropics/anthropic`). Its results arrive in the read-only `items` list.

**1. Declare the data source with a filter.** Put workspace IDs, which look like `wrkspc_...`, in `workspace_ids`. Replace the placeholder with a real ID from your organization.

```terraform
data "anthropic_telemetry_destinations" "example" {
  workspace_ids = ["wrkspc_..."]
  max_items     = 10
}
```

**2. Stay within the limit.** At most 100 IDs may be sent, and they go to the API as `workspace_ids[]`. A destination is returned if it covers at least one of them.

**3. Decide whether to cap the results.** `max_items` is the maximum number of items to fetch. Omit it, or set it to 0, to fetch everything. Both `max_items` (Number) and `workspace_ids` (List of String) are optional.

**4. Know what "covers" means.** A destination covers a workspace in any of three cases:

- its `workspaces.type` is `all`
- its `include` list has the workspace
- its `exclude` list doesn't have the workspace

**5. Check for the causes of empty or unexpected results.** An empty `workspace_ids` list matches nothing, so it is not a way to ask for every destination. An ID that doesn't belong to one of the organization's workspaces matches no destination, not even one whose type is `all`. The filter also ignores state: enabled and disabled destinations can both match, so a match alone does not show that a destination is receiving deliveries.